**I only want one rough dollar figure per agent run in the Claude Agent SDK. Do I really have to add up tokens from every message and price them myself?**

You don't. The agent loop finishes with a result message that already includes `total_cost_usd`, the cumulative estimated cost. Its type is `SDKResultMessage` in the TypeScript SDK and `ResultMessage` in the Python SDK.

If the estimated total is all you're after, skip the per-step usage on the assistant messages and take the last nonzero `total_cost_usd` value you receive. In streaming input mode, a `/clear`, `/reset` or `/new` sent by your app restarts the running total. Also remember that the value is a client-side estimate, suitable for approximate budgeting but not for billing end users.